`opentelemetry-0_33`, `jiff-0_2` and `time-0_3` are non-default Cargo features of the `anthropic` crate, Anthropic's public beta Rust SDK for the Claude API. `opentelemetry-0_33` produces an OpenTelemetry span for each API call. `jiff-0_2` and `time-0_3` add conversions between the SDK's `Timestamp` or `Date` types and the types of the jiff and time crates respectively.

```sh
cargo add anthropic --features opentelemetry-0_33,jiff-0_2
```